**Auditing, updating and distributing Claude Code mods**

To see which mods load across a fleet, decide when a reviewed one can update, set them up in CI and containers, or offer approved ones through a hosted marketplace, a Claude Code administrator uses the organization's existing plugin management. That works because every mod (code that runs inside Claude Code) ships as a plugin. The same holds for controlling which marketplaces users can add: an administrator whose policy already runs only the organization's mods pairs it with the marketplace restrictions for plugins.